**Q: I assumed the location next to each login in my Claude account was my device's exact position. Is that right?**

No, it is only an estimate. The "Location" field on each entry in Claude's Active sessions list shows an approximate geographic location, and it is based on the IP address. Treat it as a rough indication of where the session is, and check it alongside the browser and operating system shown on the same entry.

You can review these locations under Settings > Account, in Active sessions ("Where you're logged in" in the updated Settings layout). If you see a location you don't recognize, terminate that session right away and consider changing your password.